Members of a Claude Enterprise organization are tied to custom roles by way of groups, an arrangement called role-based access control and abbreviated `rbac` in Admin API endpoint paths and scope names. Those groups have two possible origins. One provisioned by your identity provider is labeled `scim`, and one created in claude.ai is labeled `direct`. The label is found in the group's `source_type` field.